**Synchronous and batch inference as separate permissions**

Claude Platform on AWS offers two ways to call a model, and IAM treats them independently. A synchronous request, `POST /v1/messages`, is authorized by `CreateInference`. A batch, `POST /v1/messages/batches`, is authorized by `CreateBatchInference`. Both actions live in the `aws-external-anthropic` namespace.

The separation matters most when taking access away. A deny on `CreateInference` leaves batches working, and a deny on `CreateBatchInference` leaves synchronous requests working. An administrator who wants no model calls at all has to deny the two together.

It also matters when granting access. `AnthropicInferenceAccess`, the narrowest AWS managed policy that can run inference, bundles both paths. Start from the three grants of `AnthropicReadOnlyAccess`, namely `Get*`, `List*` and `CallWithBearerToken` (the action behind API key authentication). Then add `CreateInference` and `CountTokens`, along with `CreateBatchInference`, `CancelBatchInference` and `DeleteBatchInference`. "Narrowest" is relative to the other managed policies: the retained read wildcards let the holder read all content in every workspace.

Breadth of scope is common to the whole managed set. `AnthropicFullAccess`, `AnthropicReadOnlyAccess`, `AnthropicInferenceAccess`, `AnthropicLimitedAccess` and `AnthropicSelfHostedEnvironmentAccess` all apply to `Resource: "*"`, which means that none of them ties a principal to a particular workspace. A team that wants inference in one workspace only writes a custom policy and sets its `Resource` to an ARN of this shape:

```text
arn:aws:aws-external-anthropic:{region}:{account-id}:workspace/{workspace-id}
```

The region matches the one the workspace is bound to, and the final segment is the `wrkspc_...` ID also sent in the `anthropic-workspace-id` header.